`zdx-analyze-application-health` is a skill in the Zscaler plugin for Claude that analyzes the health of one or more monitored applications across the organization. It draws on scores, metrics and affected-user breakdowns from ZDX, Zscaler's digital experience product, and it identifies which applications are degraded. The plugin also offers a slash command, `/app-health`, that analyzes application health using ZDX scores and metrics.